**Troubleshooting: a Claude Compliance API integration is unavailable or shows less than expected**

The Claude Compliance API feeds Claude activity to third-party security platforms for Claude Enterprise plans and Claude Platform customers.

**Symptom: the vendor's Claude integration is not offered to your account.**
The integration may not be generally available yet. Three examples carry availability limits:

- Netskope's integration is in private preview. It connects Claude Enterprise to the AI security features of Netskope One for asset, identity, and activity visibility, policy enforcement, data security, and security posture management.
- Lumia Security's integration is in beta, and general availability is planned for December 2026. It checks Claude Enterprise conversations, files, and session transcripts against an organization's natural-language policies to find sensitive-data exposure, risky behavior, and policy violations.
- Okta's integration is described as soon available in beta to select customers. Those customers must use Okta Identity Security Posture Management alongside Claude Enterprise or Claude Platform. It surfaces overprivileged users, dormant accounts, and unused admin keys by correlating Claude usage with identity, SaaS, and cloud signals, and supports remediation by severity.

**Symptom: Microsoft Purview shows Claude Platform activity but no prompts or responses from it.**
This is a limit of the API. Purview centralizes visibility of activities across both Claude Enterprise and Claude Platform, drawing insights from the activity feed and chat conversations into Purview Data Security Posture Management and Audit. Conversation content, however, is not available through the Compliance API for Claude Platform, which supplies activity feed events such as member changes and API key creation. For Claude Enterprise users, Purview offers the same visibility that it provides for Copilot and the broader Microsoft AI ecosystem.